# Questions and answers: map types in Claude SDK schemas, by language

These answers concern structured outputs, where a class or schema passed to a Claude SDK defines the shape of the output. They describe models such as `claude-sonnet-5-6`; Claude 5.5 and earlier models differ in some rules and limits.

**Why are map types a problem?**
A map, dictionary, or record type declares no keys. Structured outputs need every key of an object spelled out, in `properties` or as a field of your class or schema. `additionalProperties` can only be `false`, which leaves Claude no way to add an unlisted key.

**What does the Python SDK do with a `dict` field?**
It sends an object with empty `properties`. The API accepts this, and Claude can fill it only with `{}`. A nested Pydantic model solves it when you know the keys.

**Is the TypeScript SDK different?**
It behaves the same way for `z.record()`: the field goes out with empty `properties` and comes back empty. Switch to `z.object()` for known keys.

**What happens in Java and Ruby?**
Both SDKs raise an error when the schema contains such a type. A map field that yields an empty object in Python or TypeScript becomes an SDK error when ported to Java or Ruby.

**How do I collect labels whose names depend on the input?**
Ask for an array. Each item is an object with a string `key` and a string `value`, both listed in `required`, and with `additionalProperties` set to `false`. The unpredictable names then travel as values of the `key` property.